The aquarium-supply shop's stock agent still fails to reach its supplier's tool server, although the developer put the supplier's new access token into the Terraform variable an hour ago. Terraform saw nothing to update.

The token feeds `token_wo` on an `anthropic_beta_vault_credential`, a Managed Agents resource in the Anthropic Terraform provider, which is in beta. That argument is write-only: Terraform sends the value to the API but stores it in neither state nor plans. Terraform can't detect when such a value changes, and the API never returns secrets, so a new token alone goes unnoticed.

Every write-only argument has a companion `_wo_version` argument for this purpose. Rotation takes two edits:

1. Supply the new secret for `token_wo`.
2. Change `token_wo_version`.

The changed version argument is what tells Terraform to send the new value on the apply.